Reviews broken down by sentiment and by topic are available to Claude as reviews analysis reports. Claude can list those reports with `listLocalFalconReviewsAnalysisReports` and get one with `getLocalFalconReviewsAnalysisReport`. Both tools come from the Local Falcon MCP server, the Claude marketplace plugin for the Local Falcon AI Visibility and local SEO platform.